# Code review: upload targets for a three-file call to a Claude connector

The change under review makes an MCP server return three upload targets in one response, using the experimental `io.modelcontextprotocol/files` extension. A target tells Claude where to send one file. The author summarized the first target's values in plain text:

```text
URL:          https://mcp.example.com/upload?name=Q3 report.pdf#page1
credentials:  "include"
headers:      Content-Length, User-Agent
extra field:  a custom trace ID
on failure:   the whole target is attached to the error report
```

**URL.** The space in the query needs percent-encoding, as does any other character that a query can't contain. The `#` has to go.

**Headers.** Claude refuses both of these. The refused names include `Authorization`, `Cookie`, `Host`, `Content-Length`, `Date`, and `User-Agent`. Put only the headers that the storage needs in `headers`, and name each one once.

**Extra field.** Remove it. A target may carry only the fields that the extension defines.

**Impact.** Any one of these mistakes costs all three files. For uploads, a bad host, query, header, or field makes Claude refuse the server's whole response. Downloads behave differently: Claude leaves that target's file out of the result, or replaces the result with an error.

**Credentials.** Several upload targets call for `"omit"`. With `"include"`, Claude has five minutes from the response to start each upload, and it can send the files one after another.

**Error reporting.** Stop attaching the target. Target URLs, target headers, form fields, inline file data, and an upload's `requestState` all stay out of logs, traces, and error reports.